**Short questions and long tasks in an SDK agent**

Dozens of chained tool calls can result from a prompt like "refactor the auth module and update the tests", since each result shapes the next step. "What files are here?" sits at the other extreme and might need only one or two passes calling `Glob` plus a pass that gives the answer, two or three in total. The Claude Agent SDK calls each of these passes through its agent loop a turn.